An operations analyst has used the TRES Finance plugin for Claude Code through a month-end close and has a mixed list of notes: one thing broke, one workflow felt clumsy, and one skill saved him real effort. He wants the plugin's team to hear all of it in a form they can act on.

The plugin includes a skill for this, `tres-request-skill-update`. It guides a user through submitting clear, actionable feedback about the plugin, its skills, or the TRES MCP, which supplies the TRES tools that the skills call. It accepts bug reports, feature requests, skill improvements, new skill ideas, MCP issues, workflow friction and positive feedback about what works well. Each of the analyst's notes, the praise included, belongs to one of those kinds.